**Payloads of the sent and received message events**

`agent.thread_message_sent` and `agent.thread_message_received` are mirror-image events in Claude Managed Agents (beta) multiagent sessions. "This thread" below is the thread whose stream carries the event.

| Event | Meaning | Payload highlights |
|---|---|---|
| `agent.thread_message_sent` | This thread sent a message to another thread | `to_session_thread_id`, `to_agent_name`, `content` |
| `agent.thread_message_received` | A message from another thread arrived on this one | `from_session_thread_id`, `from_agent_name`, `content` |

Both carry the message in `content`. They differ in how they identify the other thread: as recipient with `to_` fields, or as sender with `from_` fields.